**Q: What `ant` commands start a Managed Agents session on a dream's output store and let me test its recall?**

A: Anthropic's "Agents that remember" workshop uses three commands from the preview `ant` CLI. The first creates a Claude Managed Agents session with the dream's new memory store (`$MEM_OUT`) attached as a resource. The second sends a `user.message` event, and the third tails the replies. `$AGENT` and `$ENV` are the agent and environment IDs set up by the workshop's bootstrap script.

```bash
SES_E=$(ant beta:sessions create --agent "$AGENT" --environment-id "$ENV" \
  --title "Post-dreaming recall" \
  --resource "{\"type\":\"memory_store\",\"memory_store_id\":\"$MEM_OUT\"}" \
  --format json | jq -r .id)

ant beta:sessions:events send --session-id "$SES_E" \
  --event '{"type":"user.message","content":[{"type":"text","text":"Give me a recap: which sessions have I attended, what resources do I have links for, and what follow-ups did I flag?"}]}'

ant beta:sessions:events stream --session-id "$SES_E" --max-items -1 --format pretty
```